**Help desk log: four tickets after the Claude Desktop v6.28899.2 update**

An IT team running a third-party (3P) deployment logged these tickets after the release of 2026-11-19. Each traced back to an intended change.

**Ticket 1: tools in a local Code session can't reach GitHub.** The PAC script named in `egressProxyPacUrl` answered `DIRECT` for a GitHub host, and the firewall blocked GitHub. From this release, tools in local Code sessions could skip the proxy on that answer. System PAC files behaved the same way, and sessions on the Claude API were excepted. The team edited the script to return the proxy for that host.

**Ticket 2: the Code telemetry dashboard is empty.** The dashboard filtered on `claude-code-desktop`, but the organization had a `service.name` in `otlpResourceAttributes`, which now replaced that name in what Code sessions sent to the collector. The filter was changed to the configured name. Panels for Cowork and Chat needed no edit, because both still sent `cowork`.

**Ticket 3: an old task folder disappeared.** The app had stopped in the task's first seconds and held no record of the task. Because `chatSessionRetentionDays` and `coworkSessionRetentionDays` were both set, the app could delete folders left by unrecorded chats and Cowork tasks once they had been unchanged for the longer of the two periods.

**Ticket 4: a JAWS user on Windows can't recall the last prompt.** In Chat and Cowork, the Up arrow in an empty message box now moved focus to the last message. Recalling the prompt took Ctrl+Up on Windows and Linux, after Insert+3 with JAWS, or Cmd+Up on a Mac.